**`strict: true` and silently shorter responses**

`strict: true` makes Claude's tool inputs follow the tool's JSON Schema, yet an individual call might still fail to match that schema, or might name a client tool the request doesn't include. On models later than Claude 5.5, the Claude API response can then contain fewer tool calls than you expect. No error accompanies the shortfall, so an application can't rely on error handling to notice it.